**Troubleshooting: Skills API responses still have beta fields after the beta name was removed**

*Symptom.* An application that manages Agent Skills through a Claude SDK no longer passes any beta names, yet Skill responses still carry `display_title` and `latest_version`, and `source` still arrives as a plain string. Code that was rewritten for `display_name`, `latest_version_id`, and `source.type` does not find those fields.

*Cause.* The application calls `client.beta.skills` on an older SDK release. Those releases attach the `skills-2025-10-02` header themselves from that namespace, whether or not the caller supplies beta names, and a request with the header gets the beta response shapes.

*Check the installed release.* The beta namespace stops sending the header, and returns the same shapes as `client.skills`, from these versions onward:

| SDK | First release without the header |
| --- | --- |
| Python | 1.2.0 |
| TypeScript | 0.122.0 |
| Go | 1.68.0 |
| Java | 2.59.0 |
| PHP | 0.45.0 |
| Ruby | 1.67.0 |
| C# | 12.44.0 |

*Fixes.* One option is to call the non-beta namespace, `client.skills`, in place of `client.beta.skills`. The other is to keep `client.beta.skills` and upgrade to a release at or above the version in the table, since only such releases make the beta namespace usable for a migrated integration.

*The reverse problem.* If an upgrade broke code that still expects the beta shapes, the cause is the same version boundary. Releases below it are typed to the beta shapes, so code that depends on those types should remain on an earlier release until it has been migrated.